An accounting team lead is writing onboarding notes for a new hire and needs to describe, start to finish, what happens when someone asks Claude to clear mismatches between the ledger and the blockchain.

The tres-recon-gaps skill in the TRES Finance plugin for Claude Code lays out the sequence. Claude first confirms the target date, then applies an asset filter if the user wants one. It fetches the gap data and enriches it with fiat values and on-chain balances. Next it renders an HTML dashboard in which every gap row carries two copy-prompt buttons, Plug and Auto-fill. Clicking one copies a ready-to-paste Claude prompt for that gap. The user pastes the prompt into the chat, and Claude executes the action. Once the user is done, the workflow ends with a data collect.